**Decision guide: the Claude for Google Workspace extension or the Google Workspace connectors?**

Two features link Claude with Google tools, and they begin from opposite places.

| Your situation | Feature that fits |
|---|---|
| You are chatting at claude.ai and want Claude to search or reference Drive, Gmail, or Calendar | Google Workspace connectors in Claude |
| You are inside a Google Docs, Sheets, or Slides file and want Claude to read it and edit it directly | Claude for Google Workspace |

Claude for Google Workspace is a sidebar extension, in beta for Pro, Max, Ultra, Team, and Enterprise plans. Choose it when copying content between a file and a chat is what you want to avoid.

**What if I only have a question about the file?** The extension still fits. It can answer without changing anything, for example "Which slides mention pricing?", and its answers cite where they came from.

**What if the task needs material from outside the file?** With each message, Claude in the sidebar reads the relevant parts of the open file and your selection. It has no view of your email, your calendar, or your other Drive files, apart from content supplied by connectors you turn on. Connectors that your organization has already set up in Claude are usable from inside the sidebar. Otherwise, paste the content into the chat or attach a file.

**Is there an exception?** Spreadsheets are one. If you or your admin grants the Sheets permission for native Google charts, Claude can read, change, and delete any spreadsheet you can open, and this applies from Docs and Slides as well as from Sheets.